**`agents-md@builtin` and `cc-plugin-agents-md@builtin`**

`agents-md@builtin` was the ID, before Claude Code v2.1.285, of the built-in plugin behind the **Project instructions** setting, which controls whether `AGENTS.md` files are read. The plugin's ID is now `cc-plugin-agents-md@builtin`. Later versions of Claude Code read an entry in `pluginConfigs`, the settings key for plugin options, under either of the two IDs, so an entry saved with the earlier name is still picked up.